**Array of system blocks won't convert (Claude API, C#)**

*I've written C# for years, so this one is annoying. I assign an array literal of `TextBlockParam` to `System` on `MessageCreateParams` and it refuses to convert. The element type is right. What does it want?*

It wants a `List<TextBlockParam>` specifically. In Anthropic's C# SDK, `System` is a `MessageCreateParamsSystem?`, a union of `string` or `List<TextBlockParam>`, and your value reaches that union through an implicit conversion. That conversion needs the concrete list type, so an array literal doesn't qualify even when its elements are correct. Name the type when you construct the value:

```csharp
System = new List<TextBlockParam> {
    new() { Text = longSystemPrompt },
},
```